**Q: When I ask a coding agent to build something big, should I put every requirement into the opening sentence?**

No. Anthropic's article "How to scale agentic coding across your engineering organization" advises ordering a prompt so that the high-level goal comes first and the implementation details come after it. Its example opens with "Build a REST API for user management" and only then lists the specific endpoints and requirements. According to Anthropic, that ordering works better than mixing the goal and the details together. The advice is aimed at developers using agentic coding tools such as Claude Code, meaning tools that understand broader context and handle multi-step tasks, going beyond basic code completion.